Counting how much self-hosted Claude Managed Agents is used is possible for Anthropic through fields that name the server software without singling out a deployment, as long as they reach Anthropic. Your organization is identified by something else on Claude API calls: the server's credential. One of the naming fields states the software and its version on all model calls and model-listing requests, and it is the `User-Agent` header. The other appears in the request body of some model calls only, as the label `cma-server` in `metadata.user_id`.